**Designing Claude API access for a shared cluster: workloads in `search`, `support` and `batch` namespaces all need it. One broad federation rule, or several?**

Several: one per namespace. With Workload Identity Federation (WIF), a federation rule maps matching Kubernetes service account tokens to an Anthropic service account. When workloads in multiple namespaces need access, create a distinct rule and a distinct Anthropic service account for each namespace rather than widening a single rule.

Your cluster would therefore get three rules and three Anthropic service accounts. The `search` rule might match `system:serviceaccount:search:indexer`, for example, and target its own `svac_...` ID. Each pod then carries its namespace's values in `ANTHROPIC_FEDERATION_RULE_ID` and `ANTHROPIC_SERVICE_ACCOUNT_ID`. Avoid stretching one rule to `system:serviceaccount:*`, since that matches every service account in the cluster.